For judging how far the knowledge of Claude Sonnet 4.6 can be counted on, August 2025 is the date to use, because the model's knowledge is most extensive and reliable up to that month. January 2026 is a different figure for the same model, its training data cutoff. The August 2025 date is called the reliable knowledge cutoff.